The integration-management skill in Anthropic's claude-for-legal repository (corporate-legal plugin) labels workplan items either legal-owns or legal-supports, the latter being work that another function owns. On Day 1, HR owns employee communications and benefits coverage confirmation, with legal advising on COBRA and plan terms, and the business owns customer letters. On Day 30, IT owns the data migration privacy review and facilities owns the real estate lease review for assignment provisions. On Day 90, HR owns the harmonization documentation.